When a spreadsheet formula helper suggests something odd, its developer opens the logs to read how the model reasoned its way there. That habit worked on Claude Haiku 4.5. Since the upgrade to Claude Haiku 5.5, the logs hold the final formula but none of the reasoning text, and the developer suspects a bug in the logger.

The logger is fine. Claude Haiku 5.5 omits thinking text from responses by default, which is a change from Claude Haiku 4.5. To get readable reasoning back, the request sets `thinking.display` to `"summarized"`, and the response then carries summarized thinking that the logger can store next to the formula. Adding a prompt line such as "write out your reasoning first" is the wrong route, because prompt instructions asking the model to write its reasoning should be removed on Claude Haiku 5.5.